# Worked example: drafting a market study with Claude for PowerPoint

A consultant on a Team plan needs a market study deck for a client and uses Claude for PowerPoint, the add-in available on Pro, Max, Team, and Enterprise plans.

**Template first.** She applies her firm's template to the deck before typing any prompt. Having the template in place before asking for content is the recommended order, and Claude reads the slide master, layouts, fonts, and color scheme when it generates slides.

**Core sections.** Her first prompt is "Build a market sizing section with TAM, SAM, SOM slides." She follows it with "Create a competitive landscape slide comparing 4 players," and later "Summarize these survey results."

**Visuals from data.** One slide holds a table of figures, so she asks, "Create a bar chart from this data table." For the competitor discussion she adds, "Add a pie chart showing market share breakdown." A bulleted list of steps becomes a diagram with "Convert these bullet points into a process flow." The charts are native PowerPoint charts, which means she can edit them directly, unlike static images.

**Review.** Before finalizing, she goes through every change Claude made and checks the slides against her organization's brand guidelines. This step is needed even with the template applied: Claude for PowerPoint is not recommended for final client deliverables without human review. She also decides for herself whether the storyline and design work, because the add-in is not meant to replace her judgment on narrative flow or design. A presentation containing highly sensitive or regulated data would be a further case where the add-in is not recommended without proper controls.